Three separate bugs break prompt reuse in an appliance-warranty chatbot, and the developer has time to fix one this week. A rough measure of how much each bug wastes would settle the order.

Cache diagnostics on the Claude API provides one. When a request includes `diagnostics.previous_message_id` and the result is `model_changed`, `system_changed`, `tools_changed` or `messages_changed`, `cache_miss_reason` also carries the integer `cache_missed_input_tokens`. It estimates how many input tokens fell after the divergence point, which indicates how much cacheable prefix was lost. Grouping logged values by `type` shows which bug loses the most.

The number is derived from byte lengths before tokenization, so it is a magnitude indicator and not a billing figure. It can differ from `usage.input_tokens` and occasionally exceed it. Since each response reports only the earliest divergence, the ranking may shift after the first fix.